**Q: Isn't the GLP-1 T cell project the bio-research plugin's model of a well-focused idea? It has a clear goal and a clear method.**

No, it is the example of an over-constrained project. The Parameter Fixation Strategy skill in Anthropic's bio-research plugin describes a proposal to engineer a T cell to produce GLP-1 (glucagon-like peptide-1). Two parameters, or defining project choices, are fixed at once: GLP-1 delivery and T cell engineering. The skill's diagnosis is a poor technique-application match.

Its solution is to unfix one of the two. If you fix delivery and float the cell type, the skill says better options emerge. If you fix the T cell and float the payload, better applications emerge.